**Decision guide: whether "Advancing Claude for Financial Services" fits your needs**

"Advancing Claude for Financial Services" is an on-demand webinar on claude.com. The questions below match common interests against what Anthropic says the webinar contains.

**Are you evaluating AI for your team, or scaling a deployment you already have?**
Either answer fits. Anthropic names both groups as the audience.

**Which outcomes do you care about?**
Anthropic says the webinar gives practical insights on achieving measurable outcomes in deal execution, investment analysis, risk management, and operational efficiency. If your work falls within one of those four areas, it is in the stated scope.

**Do you want to hear how other firms adopted AI?**
Executives at financial institutions and Anthropic partners share their AI adoption experiences. The featured speakers include people from Moody's, RBC Capital Markets, The Carlyle Group and Amwins.

**Is your interest in where the sector is heading?**
Anthropic's leadership offers its perspectives on the future of AI in financial services. The two Anthropic speakers listed are Nicholas Lin, Head of Product for Financial Services, and Eleanor Dorfman, Head of Industries.

**Do you want to see Claude at work?**
The webinar has live demonstrations of native Excel workflows, real-time market intelligence, and autonomous execution capabilities.

**Does scale matter to you?**
The webinar's subject is how leading financial services institutions are transforming their operations with Claude, and industry leaders discuss how they drive AI transformation at scale.